Drivers talk to a long-haul route companion on Claude Haiku 5.5 for whole shifts. Its developer wants to shorten the history without making anyone wait, and without touching the most recent exchanges. His home-made version writes a summary in a parallel call, swaps it in, and breaks the earlier reasoning each time.

That design combines two patterns. Background compaction means a second request writes the summary while the session continues, and it is then swapped in. Keep-tail compaction leaves recent turns in place. Done client-side without a beta, both rewrite the history that preserved thinking checks: each `thinking` block's `signature` records the conversation before it and must still match.

The `compact-2026-09-04` beta provides on-demand compaction, which makes both patterns append-only with respect to that check. If the beta is not an option, the recommended shape is simple compaction, done synchronously.